A brief outage, a timeout or a 429 from the Claude API doesn't necessarily surface as an error in Go code right away. For `client.Messages.New()` and most other methods, the Anthropic Go SDK tries again after a connection error, a timeout, or HTTP 408, 409, 429 or any 5xx status, while certain create methods qualify under narrower conditions. Without any configuration, this automatic retrying stops after two extra tries, which makes three attempts overall.